# Proposal: manage Claude Tag Bundle repositories from our deployment pipeline

**Summary.** Our teams ask Claude for help with their code in Slack. The GitHub repositories that Claude can use there come from Claude Tag Bundles, which admins currently edit by hand in claude.ai. This proposal moves recurring changes into our pipeline.

**Mechanism.** The Claude Tag API reads and replaces a Bundle's repositories, so our own systems can manage them for each team. Two conditions come with it: the API is in beta, with the beta header `experimental-claude-tag-2026-10-21`, and only Claude Enterprise organizations can use it.

**Fit.** Three situations favor the API, and we have all of them:

- We want the list of repositories that Claude can use from Slack under version control.
- Team onboarding and offboarding already run in a pipeline, which should grant or remove that team's repositories.
- Claude should read some repositories, such as our documentation, without writing to them.

**What stays manual.** A one-time change is still made by editing the Bundle in claude.ai.

**Risk: stale names.** A stored list can fall behind GitHub. Imagine that `acme/api` is renamed, and a different repository later takes the name `acme/api`. If the pipeline sends the old name, it can grant Claude access to that other repository. The pipeline therefore begins every run with a fresh read of the Bundle and updates the stored names from it before sending anything.

**Risk: overwritten edits.** Each list in an update replaces the stored list, so a repository added in claude.ai after our read is removed if our list lacks it. Admins who make a manual addition should also record it in the version-controlled file.